**Q: Is there a pattern behind `ant` commands, or must I memorize each one? I'd like to guess my way around.**

There is a single pattern in the Claude API's `ant` CLI: the resource comes first and the action second.

```text
ant <resource>[:<subresource>] <action> [flags]
```

In `ant models list`, `models` is the resource and `list` is the action. A Messages call reads the same way, with flags at the end:

```bash
ant messages create --model claude-opus-5-6 --max-tokens 1024 ...
```

When guessing runs out, the built-in help covers both halves. `ant --help` prints the full resource list, and appending `--help` to any subcommand, as in `ant messages create --help`, prints the flags it takes.